The CNA TAIWAN NEWS connector, which gives Claude access to the database of Taiwan's CNA (中央社), has three tools in its fact-check group: `fact-check-guide`, `fact-check-publish` and `fact-check-review`. All three names start with the prefix `fact-check-`. The connector's marketplace listing also names fact-checking reports among the public third-party information that it draws on.